**ZDR eligibility of the advisor tool**

Zero data retention (ZDR) eligibility extends to the advisor tool, the beta Claude Platform feature in which an executor model consults a higher-intelligence advisor model mid-generation. The eligibility has a condition: restrictions apply to Covered Models. As for the data itself, the advisor model's output comes back in the API response, and nothing is stored server-side after that response.